**How member actions add or remove Claude Academy records**

When someone deletes their Claude account, or only their Claude Academy data, their course enrollments are deleted as a result. Another action brings a record in: a member who took a course under a personal account can move it to your organization, toward which it then counts. Such a moved enrollment of a current member is among those returned by the Admin API endpoint `GET /v1/organizations/academy/enrollments`.